**Lint rules for hand-built retries of refused Claude requests**

These rules check a request body that your own code resends to a fallback model after a Claude refusal. They exist because the fallback model validates the retry like any fresh request. A credit token is what the retry sends to redeem fallback credit.

**L1. Stale model settings.** Flag a `model` value that isn't the fallback model's ID on your platform, an `output_config.effort` value outside the fallback model's effort levels, and async tools on a model that doesn't support them. Flag forced tool use when the destination is Claude Sonnet 5.5, which rejects it even though Claude Haiku 5.5 accepts it.

**L2. Token with `fallbacks`.** A body that sends a credit token must have `fallbacks` removed.

**L3. Leftover speed.** Delete `speed: "fast"` unless you have fast mode on the fallback model.

**L4. A thinking type with one owner.** Flag this fragment on any model other than Claude Sonnet 5.5, the only one that accepts it:

```json
{"thinking": {"type": "between_tools"}}
```

There are two fixes. Setting another type that the fallback model accepts costs the credit token. Leaving out `thinking` preserves the token, provided that the refused request sent `server-side-fallback-2026-07-01`.

**L5. Missing thinking on Claude Opus 4.8.** Warn when the retry has no `thinking` field, because Claude Opus 4.8 then runs without thinking. Don't auto-fix this on a retry with a token, since inserting `{"type": "adaptive"}` there alone fails the match. The fix belongs in the code that builds the first request.

**L6. Unexplained edits.** When a credit is being redeemed, flag every difference from the refused request that the fields-that-must-match rules don't allow.